The nightly job that writes care labels for a houseplant shop ran on Claude Opus 4.7 with reasoning switched off. After the model ID changed to `claude-opus-5-6`, the log filled with one message:

```text
"thinking.type.disabled" is not supported for this model. Use "thinking.type.adaptive" and to minimize thinking, set "output_config.effort" to "low".
```

This 400 error from the Messages API means the request still contains `thinking: {"type": "disabled"}`. Thinking can't be turned off on Claude Opus 5.6. The fix is to change the type to `"adaptive"` or omit `thinking` (`Thinking` in C# and Go), then set `output_config.effort` to `"low"` to keep thinking minimal, as the message says.

The change affects code arriving from Claude Opus 5, 4.8, 4.7, 4.6, 4.5 or 4.1, or from Claude Sonnet 5.